**Planning a cleanup of our busiest claude.ai projects. Can the sheer number of sessions make the Compliance API refuse a delete outright?**

Yes, it can. For a project in the new projects experience, the number to watch is 5,000. With more sessions than that, the Compliance API's Delete project endpoint can refuse the request with 409 Conflict, and a refusal of this kind deletes nothing. Refusal is possible above that count, though not certain. The same 409 appears when a project has a blocking session, such as that of a thread connected to the owner's computer, so the status alone won't tell you that size is the cause. Separately, a project with many sessions that isn't refused can still need several calls to finish.